According to the customer-escalation skill in Anthropic's customer-support plugin, five kinds of issue should be handled in support rather than escalated. They are an issue with a documented solution or known workaround, a configuration or setup issue that support can resolve, a customer who needs guidance or training instead of a fix, a known limitation with a documented alternative, and an issue whose previous similar tickets were resolved at the support level.